Teaching, quality gate and context transfer were the three jobs that senior code review was carrying simultaneously at one payments company, and that load had made review the bottleneck. The team leaned toward earlier-career engineers, and some legacy services in the codebase were difficult to maintain. According to Anthropic's case study, this was the situation at Satispay when Fabio Rapposelli arrived as Chief Technology Officer in 2025.